Anthropic's retry policy for Inference hooks (Claude Enterprise only) allows exactly one extra attempt, made 100ms after a connection attempt to your AI security server fails. No other failure triggers it, and an exchange in which the server has responded is final. The second attempt draws on the original timeout budget instead of receiving a new one. Its `webhook-id` header, the unique delivery identifier, and its signature are identical to those of the first attempt.